**Learning the Claude API with only chat experience**

*Question:* I've only ever talked to Claude in chat. I figure the Claude API training is meant for people who already have API experience, so should I skip it?

*Answer:* You don't need to skip it. The Claude API material in Claude Academy's "Build with Claude" collection begins at your very first API call, and it is meant to work even for someone whose only experience with Claude is chat. Having never called the Claude API is the starting point it expects. Go to academy.claude.com and open the "Build with Claude" collection, which also covers Claude Code and agents.